**What goes at the end of a prompt for generated SQL or math?**

*Newbie here! Is there some final line people add so Claude double-checks a formula or a function before handing it over?*

There is. Append an instruction built on this template and fill in your own criteria:

```text
Before you finish, verify your answer against [test criteria].
```

For a date-parsing function, the criteria might be a few inputs with their expected outputs. A self-check request like this catches errors reliably on current Claude models, and coding and math benefit most.

Claude Opus 5 is the exception. That model verifies its work well unprompted, so remove the line when you target it. Left in, the instruction can lead to over-verification, which costs extra tokens and adds latency.